**Getting the result of a modern MCP task in the Inspector**

A finished task on a modern-era MCP connection (revision 2026-07-28) delivers its result inline, with `resultType: complete` visible in the full task object, so no blocking `tasks/result` request follows. There is also no `tasks/list` to ask the server for its tasks. For that reason the MCP Inspector's **Refresh** button covers just the handles already known to the client. All of this polling goes through a single method, `tasks/get`.